**Q: I've been avoiding the security center in Claude Enterprise because I figured it applies Anthropic's recommended settings for us. Could using it change our configuration?**

It can't. The security center is view-only and doesn't change any of your settings. It compares your organization's Claude settings with Anthropic's recommended configuration and reports the result for each security control.

When you decide to adjust something, you change that setting on its own page in Organization settings. The security center does point you there: a control with the Failed status, meaning it doesn't match the recommendation, explains why it matters and where to change it.